**As I understand it, `bypassPermissions` in the Claude Agent SDK switches off every check, so absolutely everything runs unprompted. True?**

Not entirely. In `bypassPermissions` mode, tools do run without permission prompts, but there are exceptions. One is the set of actions that no permission mode auto-approves. The other applies outside a cloud session: custom tools that your application marks `always_ask` are also excepted. Deny rules still block the calls they match, and hooks still execute and can stop an operation.

Even with those exceptions the mode is very permissive, so use it with caution. Claude Code approves most calls to tools you never listed in `allowed_tools`, including shell commands and file edits. To block particular tools in this mode, put them in `disallowed_tools`.